**Q: Design-stage metrics in Anthropic's AI-native SDLC playbook?**

There are two, and both come from git. They rely on three committed files: intent.md (the idea in its originator's terms), spec.md (the requirements and design spec), and plan.md (the implementation plan written in the Build stage).

The leading indicator is the elapsed time between the intent.md commit and the spec.md commit for the same change. That is two git timestamps, compared with the old requirements-plus-design cycle.

The lagging indicator is requirements rework after build starts. To get it, count the spec.md commits dated after the first plan.md commit for the same change. The August 2026 playbook notes that git log gives this figure directly.